Protecting credentials at rest and monitoring logs are two best practices for MCP tunnels on Claude Platform, currently a research preview. The first asks operators to handle private keys and tunnel tokens under the secrets-management practices that their organization already follows. The second asks them to set alerts on three kinds of signal from the tunnel stack: warnings, errors and unusual traffic patterns.